An employee's laptop went missing on a train, and an organization admin cut off that member's access to Claude. The head of IT now wants to verify that the action ran to the end. The Claude Compliance API records it as `org_user_trusted_devices_revoked`, meaning an admin revoked a member's trusted devices and signed the member out of all active sessions. Calling `GET /v1/compliance/activities` with `activity_types[]=org_user_trusted_devices_revoked` returns these entries. The `user_id` field is the member's tagged ID, `devices_revoked_count` is the number of trusted devices revoked, and `sessions_revoked_count` is the number of active sessions ended. The field to check is the boolean `completed`. A value of false marks an attempt that revoked the counted credentials but failed before finishing.